A developer at a museum archive stores entity descriptions as free text and keeps writing regular expressions to pull out dates and bullet points. She wants every entity record to come back in one fixed shape. The Claude Cookbook guide "Knowledge graph construction with Claude", published March 23, 2026, solves this in Python by defining the profile as Pydantic models that Claude fills through structured outputs:

```python
class TimeRange(BaseModel):
    start: str  # YYYY or YYYY-MM, or "unknown"
    end: str  # YYYY or YYYY-MM, or "ongoing"

class EntityProfile(BaseModel):
    summary: str
    key_facts: list[str]
    time_range: TimeRange
```

`EntityProfile` carries a prose summary, a list of key facts and a nested time range. Both dates are strings, so a start can be "unknown" and an end can be "ongoing". The guide passes `EntityProfile` as `output_format` to `client.messages.parse` with `claude-sonnet-5-5`.